Sprint planning at a robotics-kit company has hit a snag. The lesson-generating agent already runs in a cloud sandbox with no sign-up step, so the lead assumed every related capability was equally open and put two more on next week's board: MCP tunnels and dreaming.

Those two sit behind an extra gate. Claude Managed Agents as a whole is in beta, and cloud or self-hosted sandboxes can be used without applying, provided the organization does not have HIPAA readiness enabled. Within that beta, MCP tunnels and dreaming are in a more limited research preview. Enabling either one means requesting access to the research preview through the form at https://claude.com/form/claude-managed-agents. The practical step for the lead is to submit that request first and treat both tickets as dependent on it, while work on the rest of the agent continues.